List Session Thread Events, a beta Managed Agents endpoint, can be called on the Claude API with curl. The request goes to `api.anthropic.com`, carries the session and thread IDs in the path, and passes the API key as a bearer token:

```bash
curl https://api.anthropic.com/v1/sessions/$SESSION_ID/threads/$THREAD_ID/events \
    -H 'anthropic-version: 2026-10-21' \
    -H 'anthropic-beta: managed-agents-2026-04-01' \
    -H "Authorization: Bearer $ANTHROPIC_API_KEY"
```

The response lists the thread's events under `data`.